**The working folder for SOX documentation**

The working folder is the folder on your machine that Claude Cowork uses for both input and output when drafting SOX documentation. To set it, drag the walkthrough notes, the prior-year narrative, the risk and control matrix (RCM) template and the system screenshots into one folder, such as `Controls / Order-to-Cash`, then give Claude access to it in the Claude desktop app. Claude reads those files and writes the narrative, matrix and flowchart back to the same folder.